The plain 5-minute prompt cache was by far the most expensive setting when Anthropic paused every turn of a 20-issue triage session for 6 minutes. Mean cost per session in USD:

| Setting | Claude Fable 5.1 | Claude Fable 5.2 |
| --- | --- | --- |
| 5-minute cache | $22.89 | $20.36 |
| 1-hour cache | $3.01 | $2.61 |
| 5-minute cache with keep-alive | $2.62 | $2.50 |

Keep-alive means a `max_tokens: 0` request on the unchanged prefix every 4 minutes.